A Model Context Protocol (MCP) server answering `resources/read` under version 2026-07-28 does not hand back the resource data as one bare object. It returns a list, and every entry in that list is either a `TextResourceContents` item or a `BlobResourceContents` item. That list lives in the `contents` field of `ReadResourceResult`, the type that describes a resource read result.